Claude's request to a connected system goes out either with a credential attached or, in the case of AWS, signed with one. Where that credential comes from varies. AWS and Google Cloud swap the identity token for a short-lived cloud credential, an authorization server swaps it for an access token, and a gateway needs no swap because it verifies the token itself. The component that attaches or signs and then forwards is Agent Proxy, working within Claude Tag's Federated agent access.